**Q: We're on GitLab. While Claude Code watches my change, can it reply to comments or retry a failed check?**

Yes, through the `CodeHost` tool. It posts a comment, resolves a thread, or re-runs a failed GitLab or Azure DevOps check, and it does these things under your name. Several conditions apply. You need Claude Code v2.1.348 or later. The tool is available during a `/ship` or `/steward` watch on GitLab, Bitbucket, or Azure DevOps, and it is not available during a limited watch. Bitbucket is among the supported hosts for the tool, but the re-run action is for failed GitLab or Azure DevOps checks. On GitLab, commenting, resolving threads and re-running failed checks are all covered.